With `thinking: {"type": "between_tools"}` on Claude Sonnet 5.5, `thinking` blocks still appear even though up-front thinking is off. They hold notes the model writes between tool calls, once a note exceeds a sentence or two, and each block shows a summary of its note. Send them back to the Claude API unmodified along with the remainder of the assistant turn. On return, a block supplies the model with its complete original note rather than the summary.